**How does my application container know where its SPIRE token is?**

*spiffe-helper runs fine as a sidecar, but I haven't told the app anything yet. Is there an environment variable for this?*

There is: `ANTHROPIC_IDENTITY_TOKEN_FILE`. With Workload Identity Federation, a workload that authenticates to the Claude API using a JWT-SVID (the signed JWT that SPIRE issues as its identity) finds the token through that variable. In the Kubernetes sidecar pattern, it goes on the application container:

```text
ANTHROPIC_IDENTITY_TOKEN_FILE=/var/run/secrets/anthropic.com/token
```

You can derive the value from `helper.conf`. spiffe-helper writes the JWT-SVID file under `cert_dir`, so the path is that directory followed by `jwt_svid_file_name`:

```text helper.conf
cert_dir = "/var/run/secrets/anthropic.com"

jwt_svids = [{
    jwt_audience       = "https://api.anthropic.com"
    jwt_svid_file_name = "token"
}]
```